Lucía tags each of her newsroom agents' memory containers with small labels such as desk, owner and stage. Whenever one label changes, her code resends the complete set for fear of wiping the others, and she has no idea how to get rid of an obsolete one.

The resending is unnecessary. In the beta Update a Memory Store endpoint for Claude Managed Agents on Amazon Bedrock, the optional `metadata` body parameter (a map or null) carries changes to apply, not a full replacement. A key set to a string is added or replaced, a key set to `null` is removed, and keys left out keep their values.

```json
{"metadata": {"owner": "lucia", "stage": null}}
```

Sent to `POST /anthropic/v1/memory_stores/{memory_store_id}`, this body sets `owner`, removes `stage` and leaves `desk` alone. The result may hold at most 16 key-value pairs.